**Worked example: preparing a classroom with Bubble Letter Generator**

Suppose a teacher is setting up a room and wants matching lettering throughout. She finds Bubble Letter Generator in the Claude marketplace and reads what the plugin includes: Pagespool for FontForge, which connects to `api.pagespool.com`, and a component called bubble-letter-generator.

Her first need is a label for every child's coat hook. The marketplace description of bubble-letter-generator names coat hooks among its uses, alongside door signs, name tags and place cards. It also accepts a list of names, so the class list is suitable input. The description covers bubble, balloon, puffy and graffiti letters, and she asks for puffy ones.

Next comes an activity for the first morning. The plugin can make a page to color in for each name, so the same class list yields one coloring page per child. Since these pages go to a printer, the PDF is the format that matches.

The classroom door needs a few words of welcome. A colored sign fits this job, and graffiti style is another look that the plugin offers. Because only one sign is involved, it can be delivered as a picture.

Last is an alphabet for the wall. Bubble Letter Generator can produce letters to cut out for that purpose, and if the teacher uses a cutting machine, the SVG is the file made for it.